**Worked example: counting calls and scoring a case with `claude plugin eval`**

Suppose a Claude Code plugin has four eval cases. Each case has two unweighted graders (pass/fail checks): a regex over the reply and an `llm` grader that a judge model scores. All four cases run both with the plugin and without it.

*Agent runs.* The default is three runs per case, because one run of a non-deterministic agent says little. With the plugin, that is roughly cases × runs, or 4 × 3 = 12. The no-plugin baseline adds the same number, for 24 in total and six per case.

*Judge calls.* Every `llm` or `baseline` grader makes three short judge calls per run. If the one `llm` grader is judged in all 24 runs, that is 72 short calls. The regex grader adds none.

*Who pays.* All of these are real model calls made with the authentication and model provider of your normal Claude Code sessions, and `claude plugin eval init` makes such calls too. They count against your plan's usage limits or your API bill. The cost that the command prints is a list-price estimate of them.

*Scoring one case with the plugin loaded.*

| Run | Regex | `llm` grader | Run score |
|---|---|---|---|
| 1 | pass | pass | 1.0 |
| 2 | pass | fail | 0.5 |
| 3 | pass | pass | 1.0 |

Each run scores the fraction of graders that passed, and weights would change that fraction had any been set. The case's score is the mean, about 0.83. A case passes when its score meets `--threshold`, so this one fails at the default of `1.0`.